A developer maintaining a provisioning tool for a coworking network has two code paths in her HTTP client. One handles the stored key that the nightly job uses, and the other handles the short-lived token that admins use from a terminal. She would like to collapse them into one.

Claude Platform allows that. An Admin API key and an access token with the `org:admin` scope are both credentials for managing an organization, and either can travel in the `Authorization` header with the `Bearer` prefix:

```
Authorization: Bearer <credential>
```

An Admin API key has a second option, the `x-api-key` header:

```
x-api-key: <credential>
```

For a client that must handle both kinds of credential, `Authorization: Bearer` is the form that covers both, so she can use it everywhere. A job that only ever sends a key may keep using `x-api-key`.